Dates typed into filenames are the only way a genealogy startup tracks which test data produced which eval report for its Claude-based family history writer. Renamed attachments have already caused confusion.

A Claude API hillclimb report can carry this provenance itself. The optional `source` object in `state.json` (hillclimb state schema v2) appears as a grey header bar in `report.html`:

```ts
source?: {
  path:         string,
  n_files:      number,
  content_sha:  string,
  generated_at: string,
}
```

`path` is the relative path of the data directory, and `n_files` is a number giving the file count. `content_sha` is a sha256 computed over sorted (relpath, file-sha) pairs, which gives the team a fingerprint of the data to compare between reports. `generated_at` is an ISO 8601 timestamp. The renderer hides absent fields, so a custom adapter has to include `source` for the bar to show.